**Q: Each of my users gets a different tool list on the Claude API. The system prompt is identical, so why don't users share cache hits?**

Tool definitions come first in the rendered prompt, at position 0, ahead of `system` and `messages`. Claude's prompt caching is a prefix match, where a difference invalidates everything that follows it. Consider this Python argument, where `build_tools` is your own helper:

```python
tools=build_tools(user)
```

If it returns a different set per user, the prompts already diverge in the tools portion. Your identical system prompt sits behind that difference, so nothing caches across users. To share entries, the tool list has to render the same way for those users; anything user-specific belongs after the last `cache_control` breakpoint, which marks the end of the cached prefix.